Should-trigger queries are the test prompts for which Claude ought to invoke the skill being tested. The skill-creator skill in Anthropic's claude-plugins-official GitHub repository asks for 8-10 of them during description optimization, and its stated aim for them is coverage. That means different phrasings of the same intent, some formal and some casual; cases where the user never names the skill or file type but clearly needs it; uncommon use cases; and cases where the skill competes with another skill but should win.